After a messy first attempt to connect Claude Enterprise to a brewery's batch-tracking MCP server, the brewery's developer has two problems. The provisioning step has to be repeated, and a certificate authority (CA) that nothing uses has been left behind.

MCP tunnels in Claude Enterprise treat both jobs as setup repairs: running setup again and revoking an unused CA. The Setup repairs reference describes each procedure.

Before repeating setup, the developer checks the network path. The `setup` component connects to `api.anthropic.com` on 443 TCP on each run with a setup token, including a later CA replacement. If the brewery has a Claude IP allowlist, Anthropic checks the address when setup runs, and a missing address makes setup fail with 403. An Owner or Primary Owner adds the egress address. A forward proxy that intercepts TLS must pass the `anthropic-beta` header unchanged in those requests.